Noor, a site reliability engineer, wants a reminder about the status page to appear while Claude Code works, early on but not in every session.

She needs a tip object in `spinnerTipsOverride.tips`, available in Claude Code v2.1.247 or later and honored from user settings, the `--settings` flag, and managed settings. Two fields are required. `id` takes up to 64 letters, digits, `.`, `_`, or `-`; when two entries share an id, the first is used. `text` is one line of up to 500 characters, with ANSI escapes and control characters stripped and whitespace collapsed.

The optional `cooldownSessions` (`0` to `1000`, default `0`) is how many sessions to wait before showing the tip again. The optional `priority` (`-10` to `10`, default `0`) orders tips unshown equally long, higher first.

```json
{
  "spinnerTipsOverride": {
    "tips": [
      {
        "id": "status-page",
        "text": "Check the status page before paging anyone",
        "cooldownSessions": 10,
        "priority": 3
      }
    ]
  }
}
```